After a merger, Nadia, a product operations manager, finds her team's knowledge scattered. Discussions happen in Slack, one half of the company keeps documents in Google Workspace, and the other half uses SharePoint and Outlook. She runs the same search in each place and pastes results into a spreadsheet.

Claude's Microsoft 365 connector works with enterprise search. When enterprise search is enabled, it can query Microsoft 365 alongside other connected services, giving unified search across Slack, Google Workspace, Microsoft 365, and more.

For the Microsoft side, work accounts need the connector set up first: a Microsoft Entra Global Administrator grants consent for the tenant, and on Team and Enterprise plans a Claude organization owner enables the connector. Claude mirrors Nadia's existing Microsoft 365 permissions, so she sees nothing there she couldn't already open.